**Weighing better answers against a bigger bill**

Hannah is the product lead for a tutoring app that uses the Claude API to solve multi-step physics problems. An engineer proposes letting Claude reason at length before each answer, and Hannah wants to know what the team gains and what it gives up.

The proposal is extended thinking, Claude's feature for working through complex problems before it generates a final response. It brings three benefits: better reasoning on complex tasks, increased accuracy on difficult problems, and transparency into Claude's thought process.

It also carries three trade-offs. Costs are higher, because the tokens Claude spends thinking are paid for. Latency increases, because thinking takes time, so students wait longer. Response handling in code becomes more complex, since the reply holds a thinking block and then a text block. Hannah's team should optimize its standard prompt first and add thinking only if accuracy still falls short.